**Q: I assumed Claude's User Profiles follow one set of rules on every cloud, and that zero data retention is open to any customer. True?**

Verify both before relying on them. User Profiles, the Claude Platform feature for attributing requests to profiles, has rules documented for each cloud platform, and those are on the `platforms` page. Zero data retention is a matter of eligibility, and the `check-eligibility` page covers which customers are eligible.

Both pages are linked from the User Profiles overview at `https://platform.claude.com/docs/en/manage-claude/user-profiles.md`. Open `platforms` and read the rules for the cloud you deploy on. Use `check-eligibility` when you need to know whether a given customer qualifies.